An IT administrator has been asked to remove a draft that a colleague attached to a Claude chat by mistake. Before acting, he wonders whether he could bring it back if he picks the wrong one. With the Claude Compliance API, he could not. The removal call is:

```
DELETE /v1/compliance/apps/chats/files/{claude_file_id}
```

It permanently deletes the specific file whose ID is given as `claude_file_id`, and it is a destructive operation that cannot be undone. To check his target first, he can send a GET request to the same path, which returns only the file's metadata, including its display name. The two requests differ only in method, so the word DELETE is what turns a lookup into permanent removal.